Browser toolset helpers are imported from `anthropic.tools.browser` in Python, which calls for `anthropic` 2.0 or later, and from `@anthropic-ai/sdk/helpers/beta/toolsets` in TypeScript, which calls for `@anthropic-ai/sdk` 1.0 or later. Add a runtime of Python 3.10+ or Node.js 20+ and an Anthropic API key stored in `ANTHROPIC_API_KEY`, and the SDK, runtime and key requirements of the Browser Toolset Quickstart (anthropics/claude-quickstarts) are met. For TypeScript, `package.json` pins the SDK, installed with:

```bash
cd browser-toolset/typescript
npm install
```